**Q: First day with the `docx` library! I assume `\n` gives me a new line like in any JavaScript string. Anything else I should know about text?**

That assumption is mistaken. The `docx-js.md` tutorial in the resume-generator demo of anthropics/claude-agent-sdk-demos says never to use `\n` for line breaks and to create a separate Paragraph for each line. It adds that text always goes in `TextRun` objects within a Paragraph's `children`, never in a text property directly on the Paragraph. It also says to always set a default font through `styles.default.document.run.font`, with Arial recommended, and to use custom styles for visual hierarchy.

```javascript
const doc = new Document({
  styles: { default: { document: { run: { font: "Arial", size: 24 } } } },
  sections: [{ children: [
    new Paragraph({ children: [new TextRun("Line 1")] }),
    new Paragraph({ children: [new TextRun("Line 2")] })
  ] }]
});
```